`rubric.md` is the file that holds the configurable decision logic of the Prior Authorization Review skill in Anthropic's anthropics/healthcare repository. The skill's Intake & Assessment subskill marks decision policy enforcement as critical. Claude is told to read `rubric.md` first, before making any decision, so that it understands the current policy. It must then apply the decision rules and follow the evaluation order specified in that file, and it must not use outdated or hardcoded decision logic.